**Minimal Scribe flow**

The Scribe Transcription Pipeline use case in the partner-built Zoom plugin for Claude lays out a minimal flow for Zoom AI Services Scribe. It begins with an input file or storage prefix and ends with saving the transcript:

```text
input file or storage prefix
  -> generate Build JWT
  -> choose fast mode or batch mode
  -> submit Scribe request
  -> receive transcript JSON or batch job state
  -> persist transcript output
```

The Build JWT is the credential generated in this flow, a different type from a normal OAuth token.